# Lecture notes: the self-serve path to HIPAA-ready Claude API access

**Two paths.** HIPAA readiness lets an organization process protected health information (PHI) through eligible Claude API features after executing a Business Associate Agreement (BAA). An eligible organization that accepts Anthropic's standard BAA can enable it in the Claude Console. One that requires negotiated terms works with its account team. Organizations with a zero data retention (ZDR) arrangement can't use the self-serve configuration; Anthropic's HIPAA Implementation Guide, in the Trust Center at `trust.anthropic.com/resources`, explains how the BAA applies to them.

**The entry point.** Self-serve setup begins at `platform.claude.com/data-controls/privacy`, the Console's Data privacy page. A **HIPAA compliance** card appears there for organization admins who hold the HIPAA management permission. Should the address land on a different page, that page holds the card. When the card is missing and the page has a dropdown menu at the top, choosing **Organization** is the next move.

**The agreement.** Two documents are downloaded, the Business Associate Agreement and the HIPAA Implementation Guide, and each step opens only once the previous document has been downloaded. Acceptance must come from an authorized legal representative of the organization. The enablement is tied to the exact BAA version that was downloaded.

**The delay.** Controls may need up to an hour after acceptance to apply.

**Scope and permanence.** Enforcement happens at the organization level, and no administrator can switch the configuration off afterward. General-purpose API access therefore belongs in a second organization.

**Point to remember for review.** Because enablement is both organization-wide and irreversible, the choice of organization is settled before the agreement is accepted. Acceptance offers no later opportunity to change it for that organization.